`bundle_on_call` is the error code that protects one particular Claude Tag Bundle: the one claude.ai attaches during an on-call setup. The Claude Tag API, a beta for Claude Enterprise organizations only, returns the code with status `400` when a request tries to change that Bundle's contents, meaning its instructions, repositories, plugins, credentials, or domain entries. Listing and reading the on-call Bundle work through the API. Changes to its contents are made in claude.ai.